A frontend team lead has three wishes for Claude Code: lint after every edit, notify the team channel when work finishes, and stop a certain command before it ever runs.

Anthropic's June 18, 2026 article "Steering Claude Code" recommended hooks for anything that should happen deterministically, and listed these very cases: running linters after edits, posting to Slack on completion, and blocking specific commands before they execute. Hooks are commands, HTTP endpoints or LLM prompts that fire on lifecycle events, and they can be registered in `settings.json`. For the third wish, the lead uses a `PreToolUse` hook, which can inspect any tool call and exit with code 2 to deny it. The blocking hook's standard error is saved in context, so Claude knows why the call was denied.